After an acquisition, a warehouse-robotics company finds itself with one fleet-diagnostics agent on Microsoft Foundry and another on Amazon Bedrock. Both drown in old telemetry tool results, and the merged team wants a single fix that works on either cloud.

Context editing fits. This Claude Platform feature clears selected content, such as old tool results (`clear_tool_uses_20250919`), from conversation history server-side. It is offered in beta through the Messages API on:

- Claude API
- Amazon Bedrock
- Amazon Bedrock (bedrock-runtime)
- Claude Platform on AWS
- Claude Models on Google Cloud (Anthropic managed)
- Claude Models on Google Cloud (Google managed)
- Microsoft Foundry

Both of the team's clouds are covered, and a later move to Google Cloud would be as well. The status is beta on all seven, and the required beta header is `context-management-2025-06-27`.